**Q: I heard any `_meta` prefix containing "mcp" is off limits. Does that rule out `com.example.mcp/` for my server?**

No, `com.example.mcp/` is not reserved. The Model Context Protocol (MCP) rule in the 2026-07-28 schema looks at one position only: the second dot-separated label of the prefix on a `_meta` metadata key. If that second label is `modelcontextprotocol` or `mcp`, the prefix is reserved for MCP's own use.

These four prefixes are all reserved:

- `io.modelcontextprotocol/`
- `dev.mcp/`
- `org.modelcontextprotocol.api/`
- `com.mcp.tools/`

In `com.example.mcp/`, the second label is `example` and `mcp` comes third, so the reservation does not apply. Additional labels after the second one don't free a prefix either, as `org.modelcontextprotocol.api/` and `com.mcp.tools/` show.